The single-chat "Memory" option in Claude's "+" menu behaves the same inside projects as outside them. Each project has its own memory, and a project chat started with the option off uses neither that project memory nor your own account memory. As with any chat, it has to be turned off before the first message. Voice mode follows the same ordering: to begin a voice conversation with Claude without memory, turn memory off first and then tap the voice button.